During code review of a Ruby app that uses the Claude API, a literal key in the client setup deserves a question: must this specific key be injected here? If not, the key should come out and the client should resolve credentials from the environment with a plain `Anthropic::Client.new`. If it must, the Anthropic Ruby SDK has an explicit form reserved for that need, the `api_key:` keyword:

```ruby
# Only when a specific key must be injected
client = Anthropic::Client.new(api_key: "your-api-key")
```